Every request to an MCP server can be tied to a specific agent when the server accepts a credential that the agent's platform issued to that agent alone. Accepting the credential is what lets agents take actions in the server. The credential is a Workload Authorization Grant (WAG), defined by an open OAuth-based standard, and Anthropic named PostHog and Datadog on December 8, 2026 as companies whose MCP servers support it.